The monitoring board for a real estate listing writer shows zero failed Claude API streams, yet agents keep sending screenshots of descriptions that end mid-sentence. The alerting counts only error events.

A streaming refusal would never show up in that count. When a safety classifier stops a response, the Claude API closes the stream in the normal way, with no error event. The stop reason comes only at the end: in the Messages API, `stop_reason` `"refusal"` arrives on the `message_delta` event, just before `message_stop`.

The screenshots have a related cause. Events that the app already received stay as they were, so the API can't take back text that is on screen. The listing tool has to read the stop reason after each stream, count `"refusal"` in its monitoring, and replace the half-written description with a message itself.